Design-space-explore, a skill in Anthropic's Claude for Manufacturing plugin, generates CAD variants but runs no analysis and decides nothing about the trade study. What it delivers is a handoff package with two parts: the variant manifest describing each variant, and a generation report covering what succeeded, what failed to regenerate and why, and what was skipped and why. An analysis tool or a person evaluates the package and returns results into it, and the `trade-study-report` skill then consumes those results.